A travel assistant that needs new instructions after ten turns cannot slip them into its next request if it runs on a message thread, the Claude Messages API beta that stores a conversation on the server for a short time. Instructions and tool definitions are read once, when the thread starts, and so is any `cache_control` attached to them. The application therefore resends the whole conversation with the updated `system` or `tools` and `"thread": {"type": "create"}`, which opens a new thread. With Claude Sonnet 5.6 and certain other models, earlier `thinking` and `redacted_thinking` blocks should be dropped from that request to avoid a possible 400.